**Pull request description: record the gaps instead of the lists**

This change shrinks our Python table of Messages API classifier refusal coverage for Claude. Classifier refusals are responses with `stop_reason` set to `refusal`, returned when a safety check on the request or response declines it. For the Claude Opus and Claude Fable families, the table now stores only the platforms whose lists omit a model.

```python
BEDROCK = "Amazon Bedrock"
AZURE = "Microsoft Foundry (hosted on Azure)"

NOT_LISTED_ON = {
    "Claude Opus 5.6": {BEDROCK, AZURE},
    "Claude Opus 5.5": set(),
    "Claude Opus 5": set(),
    "Claude Fable 5.2": {BEDROCK, AZURE},
    "Claude Fable 5.1": {AZURE},
    "Claude Fable 5": {AZURE},
}
```

**Reading the Opus rows.** The empty sets mean that Claude Opus 5.5 and Claude Opus 5 are listed everywhere. Claude Opus 5.6 is absent from exactly two lists.

**Reading the Fable rows.** Amazon Bedrock (bedrock-runtime), Claude Platform on AWS, Claude Models on Google Cloud and Microsoft Foundry (hosted on Anthropic) appear in no set, because each lists Claude Fable 5.2, 5.1 and 5. Amazon Bedrock covers Claude Fable 5.1 and Claude Fable 5 only, and the Azure-hosted Foundry list has no Claude Fable entry.

**A check for reviewers.** Four rows contain `AZURE`. Adding Claude Mythos 5.2, Claude Mythos 5.1 and Claude Mythos 5, which this table does not track, gives the seven models that Microsoft Foundry (hosted on Anthropic) lists and Microsoft Foundry (hosted on Azure) does not.

**Caution.** `BEDROCK` does not stand for Amazon Bedrock (bedrock-runtime). That is a separate platform, and it lists both Claude Opus 5.6 and Claude Fable 5.2.